A freelance developer making a Linux app for remote music lessons has a window where the teacher types a room name and a token, and he needs the steps that actually connect. The GTK example in the partner-built Zoom plugin (anthropics/knowledge-work-plugins) joins a Zoom Video SDK session in two stages. First it fills a `ZoomVideoSDKInitParams` with the domain `https://zoom.us` and calls `initialize`. Next it builds a `ZoomVideoSDKSessionContext`, sets `sessionName` and `token` from the text entry fields, and calls `joinSession`. Both stages run inside the `on_join_clicked` handler of the example's `MainWindow`.

```cpp
void on_join_clicked() {
    ZoomVideoSDKInitParams params;
    params.domain = "https://zoom.us";
    m_sdk->initialize(params);

    ZoomVideoSDKSessionContext context;
    context.sessionName = m_sessionEntry->get_text().c_str();
    context.token = m_tokenEntry->get_text().c_str();
    m_sdk->joinSession(context);
}
```